An editor at a small magazine uses an automated browser to work on articles in a web page. She wants a whole paragraph highlighted in one step, without dragging across it from the first word to the last.

The browser toolset of the Claude beta Messages API includes `triple_click`, whose input type is `BetaBrowserTripleClickInput`. It performs a triple left-click, which typically selects a line or paragraph. The word "typically" matters: that selection is the usual result, not a guaranteed one.

The click can land at a viewport coordinate, a point measured in viewport pixels, or on an element by reference. A reference such as "ref_7" comes from a prior `read_page` or `find` result, is scoped to the tab that produced it, and becomes stale after navigation or a major re-render. Config overrides for the action are held in `BetaBrowserTripleClickConfig`.